# Code Review: A Script That Looks Up an RBAC Group

A teammate submitted this shell snippet for the Claude API's Get RBAC Group endpoint, which retrieves one RBAC Group by ID for Claude Enterprise organizations only:

```bash
RBAC_GROUP_ID="rbac_role_016J8xVtKpDq3Wy9ZmN2hR4s"
curl https://api.anthropic.com/v1/organizations/rbac_groups/$RBAC_GROUP_ID \
    -H 'Authorization: Bearer $ANTHROPIC_API_KEY'
```

**Wrong kind of ID.** The endpoint's single path parameter, `rbac_group_id`, is a string that must hold the ID of the RBAC Group. The value assigned above starts with `rbac_role_`, which in the reference's example response is the prefix of the role IDs listed in a group's `role_ids` array, for instance `["rbac_role_016J8xVtKpDq3Wy9ZmN2hR4s"]`. The group's own `id` in that example starts with `rbac_group_`, as in `rbac_group_012rppKaSVsmTo6NqRDXQXNF`, and the object's `type` is `"rbac_group"`.

**Quoting on the auth header.** The documented example passes the API key as a bearer token with `Authorization: Bearer $ANTHROPIC_API_KEY` inside double quotes. In single quotes the shell does not expand the variable, so the literal text would be sent in place of the key.

**Missing version header.** Leaving out `anthropic-version` is allowed, because the reference marks that string header as optional for this endpoint. The documented example does send it, with the value `2026-10-21`, so the revision below includes it to match.

```bash
RBAC_GROUP_ID="rbac_group_012rppKaSVsmTo6NqRDXQXNF"
curl https://api.anthropic.com/v1/organizations/rbac_groups/$RBAC_GROUP_ID \
    -H 'anthropic-version: 2026-10-21' \
    -H "Authorization: Bearer $ANTHROPIC_API_KEY"
```